**Choosing the server address when bootstrapping an environment**

Where your workers run decides which address you supply when creating an environment for a self-hosted Claude Managed Agents server. Remote workers go through the TLS proxy in front of the server, using its `https` address. Workers that share a machine with the quickstart stack use `http://127.0.0.1:8400`. One address serves two purposes, because the admin CLI contacts the server there too, and the machine running the CLI therefore needs to reach it. The address is passed to `cma-server-admin bootstrap` through the `-base-url` flag.